**`running` is held by running runs only**

`running` remains the status of a Claude Managed Agents (beta) session for as long as one of its dynamic workflow runs is running. The single idle possible in that period is a `session.status_idle` with `requires_action`, emitted when no thread is working and one is waiting on the client. A paused run has no such hold on the status, so the session can go idle with it still open. Any loop that breaks on idle can consequently exit with paused runs open and the work incomplete.